**Q: Where do I tell Claude what role to play in a Message Batch request? I want it to act as a copy editor.**

Use a system prompt, which is a way of giving Claude context and instructions, such as a particular goal or role. In a request sent to `POST /v1/messages/batches`, it goes in the `system` parameter at the top level of `params`, alongside `messages`:

```json
"system": "You are a copy editor. Fix grammar and spelling.",
"messages": [{"role": "user", "content": "Their going to the store tomorow."}]
```

The `system` parameter is optional. It accepts either a string, as above, or an array of text blocks (`TextBlockParam`). Each request in the Message Batch has its own `params`, so include `system` in every request that needs the role.